**Since the Anthropic API is stateless, I figured vague follow-ups like "write another sentence" can never work and every prompt has to restate the topic. Right?**

Short follow-ups work once you send the complete conversation history. Stateless means the Anthropic API and Claude store no messages between requests, but Claude does use the earlier turns that you include in the request. Suppose the user first asked "Define quantum computing in one sentence". If the next request contains that question, Claude's answer as an assistant message, and then "Write another sentence" as a user message, Claude understands that it should expand on the quantum computing definition it gave. The follow-up loses its meaning only when it is sent alone, without the earlier exchange.